For years, a bicycle-rental company has handed its Claude clients two secrets at once, an API key and an authentication token, because an early setup script did so and nothing complained. The route-suggestion backend is in Go, the staff console is in C#, and the billing explainer is in Java. Before moving to Claude API version `2026-10-21`, the team asks whether that habit can stay.

It can't. The C# SDK v12, Go SDK v1 and Java SDK v2 sent both values when a client had both, each in its own header. With `2026-10-21`, the key and the token share a header, so an SDK client holds one credential. When upgrading to C# v13, Go v2 or Java v3, choose the secret each client should use and pass only that one:

```csharp
AnthropicClient client = new() { AuthToken = token };
```

The Claude API expects one credential for each request.